**Q: On some Windows PCs, our `PreToolUse` hook suddenly blocks tool calls. Its command is just a quoted path to an `.exe`. Why, and how do I fix it?**

**A:** Those PCs probably lack Git for Windows. In third-party (3P) deployments, Claude Desktop v4.16336.0 (2026-11-03) changed `PreToolUse` and `PermissionRequest` hooks whose command is only a quoted path or string, with no `shell`, `args` or `"onFailure": "continue"`. Such a hook blocks calls on PCs without Git for Windows.

One fix is to install Git and reopen Claude. For an `.exe`, you can instead remove the quotes from the command and add these two keys to the hook:

```json
"args": [],
"onFailure": "block"
```